**How `zoom-oauth` routes OAuth errors**

The `zoom-oauth` skill of the partner-built Zoom plugin, found in Anthropic's knowledge-work-plugins repository, chooses a first troubleshooting guide according to the Zoom error code. Error 4709, a redirect URI mismatch that the skill calls the most common OAuth error, goes first to `troubleshooting/redirect-uri-issues.md`. Token errors in the 4700-4741 range start at `troubleshooting/token-issues.md`, which offers a diagnostic workflow. Scope errors, code 4711, begin at `troubleshooting/scope-issues.md`, which explains the causes of a mismatch.